"Output blocked by content filtering policy" is an error message that Claude users can receive. Anthropic explains it in the article "Why am I receiving an 'Output blocked by content filtering policy' error?" That article is part of the Consumers collection in the Anthropic Privacy Center (privacy.claude.com), which is written for the Claude Free, Pro and Max plans.